An architecture firm's onboarding script should switch new designers so that their Claude Enterprise (claude.ai) permissions come from the teams they belong to. An administrator currently makes each change by hand.

The Claude Enterprise Admin API updates roles with `POST /v1/organizations/users/{user_id}`, which sets a member to `user` or `managed`. A `user` is a standard member. A `managed` member receives permissions through the custom roles attached to their groups, which is what the firm wants.

The Enterprise Admin API key needs the `write:members` scope. Moving someone to `managed` also takes `write:rbac_groups`, because that member's permissions then depend on groups. With a key holding both scopes in `ANTHROPIC_API_KEY`, the Python SDK call is:

```python
client = anthropic.Anthropic()

user = client.organization.users.update("user_01AbCdEfGhIjKlMnOpQrSt", role="managed")

print(f"id: {user.id}")
print(f"role: {user.role}")
```